The tool runner is a beta helper in the Claude SDKs that runs the agentic loop for you. An agentic loop is the repeated exchange in which Claude asks for tools and your application answers with results. The runner calls the Claude API, detects tool use requests in the response, executes your tool functions, and feeds the results back to Claude. It repeats those steps until Claude stops calling tools.